Three things are never kept by a message thread (beta) on the Claude Messages API: the URLs of MCP servers, their tokens, and the `id` of the container. An agent that relies on them supplies them again on each continue request, even though that request leaves out the earlier messages, `system` and `tools`. An MCP server's authorization token can be replaced between turns without starting a new thread. The request fields to resend whenever a turn uses these resources are `container` and `mcp_servers`.